A $500.00 spend cap for an organization billed in USD is written as "50000" in the Anthropic Terraform provider, because the value counts cents. More generally, the value is a non-negative integer decimal string in the billing currency's minor unit. That value goes in the `amount` argument of `anthropic_beta_spend_limit`:

```terraform
amount = "50000"
```

To see which currency the number is measured in, read the resource's `currency` attribute, a read-only ISO 4217 code.